Whichever admin credential you load, whether an Admin API key or an `org:admin` OAuth token, it belongs to exactly one Claude Console organization. Every invite, role change or new workspace made with it through the Admin API lands there, so confirm the organization's name first. The request for that is `GET /v1/organizations/me`, whose response includes the name and the id. With the Anthropic Python SDK 1.1.0 or later and an admin-authenticated `client`, the method is `retrieve()`:

```python
org = client.beta.organization.retrieve()
print(org.name, org.id)
```